Timestamps, channel separation, and speaker hints are the three needs attached to one transcription use case: offline workflows for compliance or quality assurance (QA). Workflows of that kind are listed as a high-level scenario for Zoom AI Services Scribe. The listing comes from the `scribe` reference skill, which belongs to the partner-built Zoom plugin for Claude in Anthropic's anthropics/knowledge-work-plugins repository.